**Consolidation and namespacing for custom tools**

Consolidation and namespacing are two practices for the custom tools (operations your application runs) of a Claude Managed Agents (beta) agent. Consolidation folds related operations, such as `create_pr`, `review_pr` and `merge_pr`, into a single tool with an `action` parameter, leaving fewer and more capable tools. Namespacing puts the resource at the front of each name, as in `db_query` or `storage_read`, when tools span multiple services or resources. Both reduce ambiguity when Claude selects a tool.